**Q: Access Transparency has been enabled for us for weeks, but we never switched on the Compliance API. Is that period a blank?**

It isn't. Recording and reading are separate. With Access Transparency enabled, Anthropic records an event each time its personnel view your covered content, whether the Compliance API is on or off. The Compliance API setting decides only whether you can read those events.

Turn on the Compliance API, then query its Activity Feed for the `anthropic_access` activity type with a Compliance Access Key or an Admin API key created after the switch-on. The same rule applies if the Compliance API is turned off later: your access stops, recording continues, and the Activity Feed returns the events from that period after the Compliance API is back on.